The trace URL of a Claude Managed Agents session has the form `https://platform.claude.com/workspaces/default/agents/sessions/<session_id>`. The `default` segment names the Default workspace, so it must be swapped for the workspace ID when the API key is not in that workspace. In the Ruby SDK, the session ID comes from the object returned by the beta method `client.beta.sessions.create`:

```ruby
puts "Trace: https://platform.claude.com/workspaces/default/agents/sessions/#{session.id}"
```